**Q: We plan to key a map on `display_name` from the Anthropic Terraform provider's `anthropic_beta_skill` data source. Skill names are unique, aren't they?**

They aren't. `display_name` is a human-readable, single-line label for the Skill, with a maximum of 255 characters, and it is explicitly not unique. Two Skills can carry the same label, so a map keyed on it could have colliding keys. The read-only `id` attribute is the skill's unique identifier.

What you can rely on is that `display_name` is always set. If no display name was given when the Skill was created, the value is derived from the `name` field in the frontmatter of the Skill's SKILL.md file. In the `anthropic_beta_skill` data source, `display_name` is a read-only string.